**`def.yml` keys**

`def.yml` defines a custom Claude Approvals classifier and can be up to 64 KiB.

| Key | Required | Values |
| :- | :- | :- |
| `version` | Yes | `1`, a bare number |
| `description` | Yes | One line, up to 1,000 characters |
| `model` | Yes | The Claude model that answers |
| `prompt` | This or `prompt.md` | The question |
| `outputs` | No | Output names mapped to types and values |
| `inputs` | No | Map of input names a rule can set |
| `tools` | No | A list |
| `budget` | No | `{ time, cost }` |

A long question goes in `prompt.md` beside `def.yml`, up to 512 KiB. Claude Approvals is in public beta on Team and Enterprise plans.